Who decides what higher-speed Claude Opus 5.6 output costs on Google Cloud depends on who manages the offering. Google Cloud determines the rate on Claude Models on Google Cloud (Google managed), so its price list is the one to check. The figures of $8 input and $40 output per million tokens are Anthropic's, and they hold on Claude Models on Google Cloud (Anthropic managed). The feature being priced is fast mode, which provides up to 2.5x higher output tokens per second.